"Bound to a different conversation" is the wording of a 400 error that Claude Sonnet 5.6 returns by default on the Messages API. Whenever a request sends a thinking block back, the API verifies that everything before that block is unchanged: the system prompt, the tools, and the messages. A request that fails this verification receives the error. Claude Sonnet 5.5 might accept an identical request, which is why developers should find out whether their code edits earlier turns before changing models.